When Claude reports that a file isn't accessible from the current server configuration, the cause can be an error from a Model Context Protocol (MCP) server that refused a path outside its permitted folders. Those permitted folders are the server's roots. Claude receives the error when it requests an out-of-bounds file and can pass the explanation on to the user. This behavior depends on the server having its own root check, which the MCP SDK does not supply automatically.